When one Claude model refuses and a fallback follows, the refused model's tool call can remain in the resulting message. That leftover call should not be executed. It is recognizable as a `tool_use` block in a message whose `stop_reason` is `end_turn`. In the TypeScript SDK, a loop over `client.beta.messages.toolRunner` (beta) tests for both after `finalMessage()` and exits.

```typescript
if (
  message.stop_reason === "end_turn" &&
  message.content.some((b) => b.type === "tool_use")
) break;
```